**Bitmovin connector: charts and playback through MCP Apps**

The Bitmovin connector for Claude uses MCP Apps for two visual features described in its marketplace listing. The first is interactive charts that visualize QoE (quality of experience) metrics and ad metrics. The second is video playback: a stream in either DASH or HLS format can be played directly in the chat with Claude.